Used-car dealers receive auction condition reports of about 40 pages each, and a developer needs a ballpark of how much input one report will consume before wiring it to the Claude API.

Two per-page numbers give the estimate for Claude's PDF support. Extracted text typically takes 1,500–3,000 tokens a page, depending on how dense the content is. The image made from each page takes at most 1,568 visual tokens.

For 40 pages, that works out to roughly 60,000–120,000 text tokens plus up to 62,720 visual tokens. The text range is typical rather than guaranteed, so the developer can use token counting on a real report to estimate its cost. Standard API pricing applies to the tokens. Dense PDFs can also fill the context window before the page limit is reached, in which case splitting the document into sections is worth trying.